**Decision guide: does Photo Album Builder fit the job?**

Four questions help decide whether Photo Album Builder, an Anthropic verified plugin in the Claude plugin marketplace, matches a photo project. The answers rest on how its marketplace listing describes it.

1. **How many photos are involved?** The plugin helps a user choose between 2 and 14 photos from their library. A set of 6 holiday pictures falls inside that range, and so does a pair of portraits. A lone photo is below the range, and a set of 20 is above it, so those 20 would have to be narrowed to 14 or fewer for one sheet.

2. **Is a single sheet the desired result?** Photo Album Builder exports the selected photos as one finished album sheet. It suits someone who wants the chosen pictures brought together in a single piece.

3. **Does either layout suit the pictures?** The album sheet comes in one of two arrangements, a grid or a strip. Those are the two layouts that the listing names.

4. **Is a MegaScenes account the right place for the result?** MegaScenes is the company that made Photo Album Builder, and the finished sheet is saved in the user's MegaScenes account.

A person who answers yes to the last three questions, and whose selection numbers from 2 to 14 photos, has a task that matches what the MegaScenes plugin is described as doing.